Four platforms offer Claude Managed Agents, each in beta:

- Claude API
- Amazon Bedrock
- Claude Platform on AWS
- Claude Models on Google Cloud (Anthropic managed)

Managed Agents is Anthropic's configurable harness for running Claude as an autonomous agent. It does not behave identically everywhere: on the last three entries in the list, the cloud platforms, some features and some session behavior differ from what the Claude API provides.